**Q: How far back can I query the Claude Enterprise token usage report? I want numbers from 2025.**

You can't reach 2025 with `GET /v1/organizations/analytics/usage_report`, the legacy Claude Enterprise token usage endpoint. Its required `starting_at` query parameter has two limits. It must be no earlier than 2026-01-01T00:00:00Z. On the first page of results, it must also fall on a UTC day no more than 456 days before the current UTC day.

`starting_at` is the inclusive start of the range, so usage at that exact moment is covered. Send it as a timezone-aware RFC 3339 date-time, not as a bare date:

```
GET /v1/organizations/analytics/usage_report?starting_at=2026-03-01T00:00:00Z
```

The call needs an API key with the `read:analytics` scope.